A genealogy site lets members ask about family history books, and one member wants two volumes of 90 pages compared in a single question. The developer assumed the page allowance applied to each file separately.

It applies to the request. Claude's PDF support permits 600 pages per request, or 100 when the request's context window is below 1M tokens, and the count spans the entire payload. The two volumes add up to 180 pages: acceptable under the 600-page cap, but too many for a request with a smaller context window, where the material has to be divided among several requests.

Staying under the cap isn't sufficient on its own. PDFs with many small-font pages, complex tables or heavy graphics can use up the context window first. Splitting such a document into sections is the step to try.